No project yet? Claude can create a small starter app that runs on Claude Sonnet 5.6 when given this request:

```text
/claude-api build a small app that uses claude-sonnet-5-6
```

When a project already exists and its prompts need revising for Sonnet 5.6, another request has Claude update them and fix only the behavior that the developer has confirmed:

```text
/claude-api update this project’s prompts for claude-sonnet-5-6. Only fix behavior that I confirm.
```

Each request is plain language placed after the `/claude-api` command.